A data engineer at a streaming service has written a script that colleagues keep copying. They ask her who counts as active and when the output was last checked.

For any SQL or Python code that may be reused, the `/validate-data` skill in Anthropic's Data Analyst plugin shows this sample docstring header:

```python
"""
Analysis: Monthly Cohort Retention
Author: [Name]
Date: [Date]
Data Source: events table, users table
Last Validated: [Date] -- results matched dashboard within 2%

Purpose:
    Calculate monthly user retention cohorts based on first activity date.

Assumptions:
    - "Active" means at least one event in the month
    - Excludes test/internal accounts (user_type != 'internal')
    - Uses UTC dates throughout

Output:
    Cohort retention matrix with cohort_month rows and months_since_signup columns.
    Values are retention rates (0-100%).
"""
```

The sample, written for a monthly cohort retention analysis, records the analysis name, author, date, data source, last-validated date and result, purpose, assumptions and output. The Assumptions and Last Validated lines answer her colleagues' two questions once she adapts the header to her script.